`/v1/environments`, `/v1/agents` and `/v1/sessions` make up the list of applicable endpoints for the data handling of dynamic workflows, a beta feature of Claude Managed Agents that lets an agent write and start programs that run many agents. None of the three is eligible for HIPAA. None is eligible for zero data retention (ZDR) either, except for self-hosted Managed Agents under Legacy ZDR.